**I only want to tweak one setting on our Kubernetes install of self-hosted Claude Managed Agents. I deleted the old archive, but I have a newer one. The chart's just templates, so that should be harmless?**

It isn't harmless. Use the archive of the release that is installed. The server Helm chart deploys the image belonging to its own release, unless your values set `image.tag` or `image.reference`. If you set neither and run `helm upgrade` from a newer archive, your small settings change can become a version upgrade of both your servers and your database.

That accidental upgrade would skip the backup that the upgrade procedure calls for. Get the archive matching your installed release, and run the settings change from its top directory.